**I figured `max_tokens` only counts the visible answer. I'm using Claude Opus 5.5, so can I size it to just the text I expect back?**

That can leave too little room. In a Messages API request, `max_tokens` caps how long a reply can be, and on Claude Opus 5.5 (`claude-opus-5-5`) the cap also includes any thinking the model does before it answers. Thinking and answer share the same allowance, so pick a value large enough for both together.

A reply that reaches the limit is incomplete. When you stream, it still ends with the usual final event, `message_stop`, so look at the reply's `stop_reason`: a value of `max_tokens` tells you the length limit cut it off.